The Artifact tool in Claude Code, Anthropic's agentic coding tool, accepts larger asset uploads as of version 2.1.333. A file can now be up to 32 MiB. The earlier limit was 20 MiB, so the release raised the ceiling for each uploaded file by 12 MiB.